A newsroom editor has a jumble of jargon to record for Claude: abbreviations, slang phrases, reporters' nicknames and secret names for upcoming investigations. She wants a sensible way to sort them.

The `memory/glossary.md` template in the memory-management skill of Anthropic's productivity plugin sorts such language into four tables:

- **Acronyms**, with columns for term, meaning and context, such as OKR, Objectives & Key Results, quarterly planning
- **Internal Terms**, such as "ship it" meaning deploy to production
- **Nicknames → Full Names**, such as T standing for Todd Martinez
- **Project Codenames**, such as Horizon for a new mobile app

The glossary is the skill's complete decoder ring, searched when something isn't in the short `CLAUDE.md` file. Her abbreviations go in the first table, slang in the second, reporters' nicknames in the third and investigation names in the fourth.